The issue row is the line that represents one issue in the backlog view of Canopy, the JIRA-like app described by the Canopy build plan in Anthropic's archived repository anthropics/riv2025-long-horizon-coding-agent-demo. Its height is 40px minimum. The row shows a checkbox for bulk selection, an issue type icon colored by type, a clickable key such as "CAN-123", a summary truncated with an ellipsis, a story points badge if set, and a priority icon. It also shows at most 2 label pills plus "+N more", a 24px assignee avatar, a due date colored if overdue, and a six-dot drag handle that appears on hover.